**I unit-tested my grading function and it's green. Does that cover the eval pipeline for my Claude app?**

It covers the function, while the pre-run check targets the whole runner-plus-grader path. Push two control inputs through it end to end. The oracle is the set of reference answers, or an input that must pass, and it should score roughly 100%. The null is an empty output or a constant answer, and it should score roughly 0%. An oracle well short of 100% or a null well above 0% points to a wiring bug to fix first. Both controls belong to the minimum audit that comes before the first paid call of the eval.